Knowing about sign-in connections, the lasting app-to-account links in the beta for signing in with Claude, pays off in four cases. The first is storing refresh tokens for users. The second is a refresh that used to succeed and now returns an error. The third is cutting off one user's access, for instance after a token leak. The fourth is answering a user who wants to know if the app is linked to their Claude account. An app that only reads user details at sign-in follows the ordinary sign-in flow.